Strava has a listing in the Claude marketplace on claude.com. The listing describes the integration in one line: "Analyze, summarize, and explore your Strava data". A user who wants it in Claude follows the listing's "Add to Claude" link, which opens in a new tab.